An oral history archive gives Claude two custom tools: a quick catalog search and a transcription job for hours of tape. When Claude requests both in one turn, the whole conversation stalls until the transcript is finished, because the next user message has to include a `tool_result` for every call.

Async tools, an optional feature of the Claude API for slow custom tools, fit this case. The slow call's `tool_result` block in the next user message can carry `status: "running"`, and the tool's real output is sent in later messages.

For the archive, the next user message holds two blocks: the search result with its content, and the transcription's `tool_result` marked `status: "running"`. Each is matched to its call by `tool_use_id`. Once the transcript exists, the app sends it in a later message.